**Zero `errored` items in my batch: does that mean my histories are clean?**

*I ran thousands of Claude Sonnet 5.6 conversations through the Message Batches API as an audit for edited history. Nothing failed.*

That result doesn't show it, unless you set `prefix_mismatch_behavior: "error"`. In the Message Batches API, the unset default doesn't fail an item whose thinking blocks fail the history-editing check (the test that the system prompt, tools and earlier messages are unchanged). It drops the failing blocks or, on some models, can let them through.

An item is marked `errored` for this check only when `thinking.block_binding.prefix_mismatch_behavior` is `"error"`. Rerun the audit with that value, under the beta `thinking-binding-controls-2026-08-01`, which the field requires.